**Q: In the Anthropic TypeScript SDK I pass the store ID first to `memories.create`, so I assumed `memories.retrieve` works the same way. Does it?**

It doesn't. On the beta resource `client.beta.memoryStores.memories`, the methods that act on one existing memory take the `memoryID` as their first argument, not the `memoryStoreID`. That applies to `retrieve`, `update` and `delete`.

All three target /v1/memory_stores/{memory_store_id}/memories/{memory_id}: `retrieve` with GET, `update` with POST and `delete` with DELETE. The first two return a `BetaManagedAgentsMemory`, and `delete` returns a `BetaManagedAgentsDeletedMemory`. The store ID comes first only for `create` and `list`.

```ts
client.beta.memoryStores.memories.retrieve(memoryID, { ...params }); // GET
client.beta.memoryStores.memories.update(memoryID, { ...params });   // POST
client.beta.memoryStores.memories.delete(memoryID, { ...params });   // DELETE
```